**Q: Baseline numbers for relations in the claude-cookbooks knowledge graph eval?**

With `claude-haiku-4-5` and the guide's extraction prompt, the knowledge graph evaluation in Anthropic's claude-cookbooks repository recorded relation extraction baselines of 0.70–0.85 precision, 0.55–0.70 recall and 0.60–0.75 F1. A relation here is a link between two extracted entities, scored by whether its endpoints match a hand-labeled gold pair.

According to the evaluation's README, these ranges are indicative, since model non-determinism makes actual scores vary from run to run. The script's default model has since changed to `claude-haiku-5-5`, so a re-run is needed to refresh the figures.